**We're on Claude Enterprise, and I worry about someone phishing an employee's login. Can we limit access to company networks, and who is able to set that up?**

Yes. A Claude Enterprise organization gets an IP allowlist of its own (the feature is in beta), and owners and primary owners are the people who can configure it. Once it is on, the apps that it covers, such as Claude in a browser and the desktop and mobile apps, can reach your organization only from the IP ranges that you specify. An attacker holding a stolen sign-in then finds it much harder to use. The list applies to everyone in the organization, and owners are subject to it too.